`server_tool_use` is the content block type that marks Claude's call to the web fetch tool in a streamed Messages API response. The block arrives in a `content_block_start` event and carries an `id` and `"name": "web_fetch"`. The URL to fetch comes afterward, in a `content_block_delta` event whose delta has type `input_json_delta` and holds JSON text in `partial_json`.

```sse
event: content_block_start
data: {"type": "content_block_start", "index": 1, "content_block": {"type": "server_tool_use", "id": "srvtoolu_xyz789", "name": "web_fetch"}}

event: content_block_delta
data: {"type": "content_block_delta", "index": 1, "delta": {"type": "input_json_delta", "partial_json": "{\"url\":\"https://example.com/article\"}"}}
```